# Ruled Out and Required: Three Prohibitions in the Fund-Health Rules

The Claude for Financial Advisors plugin, published by Anthropic for Claude Cowork, includes a rules file named `partials/rules/fund-health.md`. Fund health there refers to what a connected platform reports about a portfolio's holdings: health flags on the funds held and the fund ideas next to them. Three of its rules use the word "never", and each concerns a different part of Claude's work.

| Concern | What the rules forbid | What the rules require |
| :---- | :---- | :---- |
| Wording of a flag | Phrasing it as a move on the holding, such as review, swap, trim or sell | Phrasing it as something to discuss |
| Placement | Putting fund health where a figure is measured against a reference, or into a proposed change | Keeping it out of a drift table, a draft plan, a before-and-after comparison and a rationale memo |
| Saved portfolios | Overwriting or updating a saved portfolio that an earlier run's figures were read from, or writing today's holdings into it | Saving a new portfolio |

The wording rule is stricter than it may first appear, because "review" is on the list alongside swap, trim and sell. Suggesting that a flagged fund be reviewed counts as a move on the holding.

The placement rule covers both measurement and proposals. Fund health stays away from figures set against a reference and from any change being put forward.

The rule on saved portfolios comes with a stated reason. A portfolio that an earlier run read from is the record of what that run's figures were computed against, and those figures include its fund health. The prohibition applies to portfolios that an earlier run's figures were read from.